Which access levels can be handed out from code? Hana, an IT administrator at a university lab, asks this while adding two people to a Workspace in the lab's Anthropic organization: a graduate student and the department's finance officer. In the Anthropic Terraform provider, which is public beta software, the `anthropic_workspace_member` resource has a required string argument, `workspace_role`, that sets the role of the new Workspace Member. It has four available values:

- "workspace_admin"
- "workspace_developer"
- "workspace_restricted_developer"
- "workspace_user"

For the student she picks one of these and writes it in the resource block:

```terraform
workspace_role = "workspace_developer"
```

The finance officer's case has a limit. The argument cannot be `workspace_billing`, so Hana cannot assign that role through this resource, and any membership she declares with it must use one of the four listed values.